**Using an organization's plugin skills in a Chat conversation**

A Claude for Government user who wants an organization-provided skill inside Chat should first check the Claude Desktop version. The requirement is 1.44121.4 or later; from that release on, Chat can use skills packaged in the organization's plugins. A plugin is a package that gives Claude capabilities such as skills and hooks in one step. Besides this version-dependent Chat support, Cowork and Code are the two parts of Claude Desktop where plugins run.